A day, an hour, and a minute are the three intervals into which a Claude Console or Claude Enterprise organization can split its token usage and cost figures. An organization that wants the finest view picks per-minute buckets, and one that wants a coarser view picks hourly or daily ones. This choice is a feature of the Usage and Cost Analytics API, which Anthropic offers in beta.